**Q: My client always asks for MOIC. If the platform doesn't have it, will the brief show TVPI instead, since they're close enough?**

The brief will not substitute one for the other. The `/alts-brief` skill in Anthropic's Claude for Financial Advisors plugin notes that MOIC (multiple on invested capital) and TWR (time-weighted return) are commonly asked for and commonly absent, and it tells Claude to say so rather than offer TVPI (total value to paid-in) in their place. More generally, a metric the alts platform answered without is marked "not available". It is never guessed, never shown as a dash that implies zero, and never replaced by a different metric. A metric that an error kept from the read is treated differently and is marked as pending.